**IP allowlisting: what it is**

Anthropic offers IP allowlisting, currently in beta, as a way to secure a Claude organization. With it, covered requests are accepted only when they come from specific IP ranges that the organization trusts. An attacker who obtains a leaked API key then has a much harder time using it, which can prevent data leaks and lowers the chance of being charged for abusive use. The beta is provided under the customer's agreement with Anthropic, for example the Commercial Terms of Service and the Service Specific Terms. Its settings and behavior can change while the beta lasts.